**Q: First run of Binder Gauntlet on the PD-L1 sample. My understanding is that `ground-truth.yaml` should not go into my working folder. Correct?**

Correct. For a first run of the binder-gauntlet guide in anthropics/life-sciences, three things go into the working folder: `target/`, `controls/` and your `TOOLS.md`, the file that tells Claude how to call each tool on your machine. The file `ground-truth.yaml` is the answer key, and it stays in the repository. The sample's README warns against opening it, or putting it where the session can read it, before a run. With the inputs in place, follow section 7 of the guide. When the run is over, score it against `ground-truth.yaml` and `rubric.md`.